`Unknown named parameter $model` is the error thrown when code calls Anthropic's PHP SDK for the Claude API with named parameters while an old release is installed. Releases up to and including v0.4.0 accepted a single `$params` array, so they have no parameter called `model` to match. Named-parameter streaming calls such as the one below work from v0.5.0 onward.

```php
$stream = $client->messages->createStream(
    model: 'claude-opus-5-6',
    maxTokens: 64000,
    messages: [['role' => 'user', 'content' => 'Write a haiku']],
);
```

Upgrading with `composer require "anthropic-ai/sdk"` resolves the error.